**What shape do timesheet hours end up in after the payroll-prep skill in Anthropic's Small Business plugin takes them in?**

One row per person per day. The payroll-prep skill, part of the Small Business plugin in the GitHub repository anthropics/knowledge-work-plugins, tells Claude to normalize hours into these columns:

```
person | date | in | out | break_min | regular | ot | pto | holiday | job
```

Each row holds the employee, the date, the clock-in and clock-out times and the break minutes. Regular, overtime, paid time off and holiday each get a column, and the last column is the job. The skill's timesheet intake covers three places hours can come from: Gusto, QuickBooks Payroll and an uploaded spreadsheet.